**I want a Claude Code hook that asks a second model for an opinion and passes the answer back into my session. Is there real code I can learn from?**

Read the source of the security-guidance plugin. It lives in the `anthropics/claude-plugins-official` repository on GitHub, under `plugins/security-guidance`:

```text
https://github.com/anthropics/claude-plugins-official/tree/main/plugins/security-guidance
```

It's a working example of exactly that pattern: a hook makes a separate model call and feeds the result back to the session. Hooks run your code at specific points in Claude's loop, and this plugin is built entirely on them. Its `Stop` hook, for instance, runs a background security review of the turn's git diff as a separate Claude call, and Claude is re-prompted with any findings.